**MCP tunnel certificates: key, signature and validity rules**

The certificate authority (CA) certificate and the server certificate for an MCP tunnel on Claude Platform (research preview) share two requirements. Each must be within its validity period. Each must also use RSA 2048-bit or larger, or ECDSA P-256 or larger, with a SHA-256 or stronger signature. The setup component satisfies these rules automatically, so they need checking only when certificates come from your own PKI.